**Troubleshooting: Claude doesn't get a usable error from an MCP tool**

*Applies to:* MCP servers built with version 2 of the MCP Python SDK.

*Background.* A failing tool causes the MCP server to send Claude an error message. Claude has no view of the tool's code, which leaves that message as its single clue. Each tool result also contains `isError`, a field that is true when the tool failed. A failure is reported properly only when the flag is true and a message is present.

**Symptom 1: the failure reads like a success.**

*Cause:* the tool returns its error, as in `return {"error": "..."}`. The text is delivered, but `isError` is not set to true.

*Fix:* replace the return with `raise ToolError("...")`. Import the class with `from mcp.server.mcpserver.exceptions import ToolError`.

**Symptom 2: Claude sees only a bare line, even though the tool has `if` checks.**

```plaintext
Error executing tool find_available_rooms
```

*Cause:* here `find_available_rooms` is a tool that lists meeting rooms by calling a booking API. When that API doesn't respond, no response exists for an `if` statement to inspect. The library making the call raises an exception of its own. Because it isn't a `ToolError`, no explanation reaches Claude.

*Fix:* catch the exception, meaning intercept it in your own code, and raise a `ToolError` in its place.

```python
try:
    rooms = await api.get("/rooms")  # call the booking API
except httpx2.RequestError:  # no response arrived
    raise ToolError(
        "The booking API isn't responding. "
        "Tell the staff member to try again later."
    )
```

In this snippet, `api` is the tool's connection to the booking API, and `httpx2` is the library that provides the connection.